**Letting directly registered runners reach the Anthropic API under the egress rule**

A Claude Code self-hosted runner that registers directly sends traffic that skips the self-hosted Agent Proxy, so the runner egress rule needs an extra allowance for it. Allow the Anthropic API's inbound addresses on 443 and add a hosts entry for `api.anthropic.com`. Sessions can use that opening to go around the proxy too. On Kubernetes, label those runners with `direct-api` and apply the policy that the label belongs to, `claude-runner-direct-api`.